**Large output requests refused on Bedrock**

A technical-publishing company generates manuals with `claude-opus-4-7` through Amazon Bedrock. It is upgrading self-hosted Claude Managed Agents from 0.16.0 to 0.20.0, and in testing it sees Bedrock throttle requests that ask for 128,000 output tokens.

This case can arise in upgrades from 0.16.0 or earlier for two models, `claude-opus-4-6` and `claude-opus-4-7`, when they are reached through a model gateway or Amazon Bedrock. If requests at the 128,000-token size get refused or throttled on that route, the operator lowers the output ceiling. Under `models.settings`, each affected model receives:

```yaml
max_tokens: 64000
```

The change is conditional. A deployment whose gateway or Bedrock setup accepts 128,000-token requests without throttling has no reason from this upgrade to make it. The publisher saw throttling, so it applies the value to `claude-opus-4-7`.